**Delivering SSH connections to Claude Desktop in formats other than the Linux file**

When a bootstrap server supplies Claude Desktop's configuration, the list of pre-configured SSH connections has to sit inside the response's `codeSurface` object, and it is among the keys there that need the user's consent. When the configuration arrives as a registry policy or a `.mobileconfig` instead, the list is written as a JSON string. The key that holds this list of connections in each of these formats is `sshConfigs`.